**Q: In `managedMcpServers`, I have a local MCP server that should only run on Windows and macOS. Must it have a top-level `command`? We manage a third-party (3P) Claude Desktop deployment.**

It can go without one. Claude Desktop v5.1231.0 (2026-11-10) let a local server in `managedMcpServers` leave out its own `command` if `platformOverrides` names only `win32`, `darwin` or `linux`, each with a `command`. The server then runs only on the systems named, so you would name `win32` and `darwin` and give each its `command`.

Update all devices first. Older versions drop such a server, and if dropping it empties the list, they block plugins' MCP tools.